**Q: If I sign Claude Code in to my company's organization, that only affects work repos, correct? I use voice mode and my claude.ai connectors on side projects on the same laptop.**

The sign-in isn't limited by project. While you're signed in from Claude Code to an organization managed in the Enterprise Admin Console, every Claude Code session on that computer uses the organization's provider and settings. That covers any project, in the terminal and in VS Code, so your side projects are included.

Four things aren't available during that sign-in:

- Remote Control
- Cloud sessions
- Voice mode
- Connectors from your claude.ai account

To switch back, run `claude auth login` in a terminal and select your own account.